Grouping Kanban cards by who owns them or by their epic produces collapsible horizontal bands, each with an issue count, plus an "Unassigned" or "No Epic" band. These bands are swimlanes, switched among None, Assignee and Epic from the board header. That header also lets users filter by Assignee, Type, Priority or Label, pick the active sprint if several exist, open board settings, and go fullscreen. All of this is the board view that the build plan for the JIRA-like Canopy app specifies, in `prompts/canopy/BUILD_PLAN.md` of Anthropic's archived anthropics/riv2025-long-horizon-coding-agent-demo repository.